**Q: How did J.Crew's leadership explain the thinking behind Style Advisor?**

Libby Wadle, Chief Executive Officer of J.Crew Group, spoke about it at the November 12, 2026 launch of Style Advisor, J.Crew's AI stylist that uses Claude. She said J.Crew is challenging the traditional model of online shopping, "moving beyond individual product searches toward a more connected and inspiration-led experience." Wadle also said that through its work with Anthropic, J.Crew is bringing together decades of its styling, merchandising and creative expertise "to help shape what's next for customer behavior."